Kofi talked through a garden layout with Claude while walking the yard, and a week later he wants to replay what was said. He finds the words in his chat history but no audio. That is the default behavior of Claude's voice mode. Anthropic does not keep the audio from voice conversations by default: speech is converted to text, the recording is deleted, and the transcript is saved in chat history just like a typed chat. Kofi can reread the whole exchange as text whenever he likes. The audio is kept only if a person chooses to share it. On Free, Pro, Max, and Ultra plans, users can opt to share their voice recordings with Anthropic to help improve voice mode and dictation, the feature that turns speech into typed prompts.